**A conversation about an empty column in a lite eval report**

Two engineers are finishing an eval made with the claude-api skill's `/claude-api build-eval` workflow. The full report builder isn't on their machine, so they used the lite one, `build-report-lite.mjs`.

**Ines:** The baseline column in the report has no numbers. I'll send the team `results.jsonl` instead.

**Tomas:** That file is raw output. The one intended for reading case by case is `.claude/hillclimb/<flow>/report.html`, so let's repair it. With only a baseline on disk it gives a per-case table, and the lite version links each row to its trace file.

**Ines:** What makes a column go blank?

**Tomas:** In the lite report, one of two things. Either every rep, meaning every repetition of a case, finished with a `status` that isn't ok, or `grade` has the wrong shape.

**Ines:** The statuses are ok. My runner writes `"grade": 1`.

**Tomas:** Then it's the shape. Scores display only when `grade` is a `{metric_id: number}` dict, such as `{"correct": 1}` if your metric id is `correct`. The full viewer would have shown the same mistake as dashes in the Eval table's metric columns.

**Ines:** Fixed and rebuilt. Numbers are showing.

**Tomas:** Now compare the header's variant and case counts with what was run.

**Ines:** One variant, eight cases. That matches the pilot, but our input set has forty.

**Tomas:** So the pilot can't be the baseline. Reusing a pilot is fine only when it already covered every case. Run all forty on the model we care about, then build the report from that run.